**Q: I have RNA counts and ATAC peaks from the same cells. Is there one function I can call to run the whole MultiVI analysis?**

Yes. The scvi-tools skill in Anthropic's bio-research plugin (GitHub repository anthropics/knowledge-work-plugins) includes a MultiVI reference with a complete-pipeline function, `analyze_multiome`. MultiVI is a deep generative model that learns a joint latent representation from paired RNA-seq and ATAC-seq data. The signature is:

```python
def analyze_multiome(
    adata_rna,
    adata_atac,
    batch_key=None,
    n_top_genes=4000,
    n_top_peaks=50000,
    n_latent=20,
    max_epochs=300
):
```

You pass RNA count data and ATAC peak data as two AnnData objects. The defaults are no batch column, 4,000 highly variable genes, 50,000 top peaks, 20 latent dimensions and at most 300 training epochs. The function ends with `return mdata, model`, so you get back both the MuData object holding the joint representation and the trained model.